A 400 from `POST /v1/organizations/invites` can signal a duplicate. In a Claude Enterprise organization, the Admin API refuses the invite in two such cases: the email address has a pending invite already, or the address belongs to someone who is a member now. The error names the existing resource, which tells the caller whether an earlier invite or a current member is in the way.